The marketing intake channel at a software company gets requests all day, and Rafael, the team coordinator, replies under each one with the same long instruction telling Claude which docs to use and whom to hand off to.

With Claude Tag he can give the Slack channel a standing role instead: one instruction, saved once, so requests get answered as they arrive.

```text
@Claude remember for this channel: when someone tags you on a request, answer it from the brand guidelines and the marketing process docs, name the doc you used, and route anything the docs don't cover to the right owner with a one-line summary.
```

"Remember for this channel" saves the role to channel memory, which applies to everyone's threads in the channel. This role covers requests on which someone tags Claude. Answering from docs uses a knowledge and docs connection such as Google Drive, Notion or Confluence.